Classes like `AnthropicOkHttpClient` and `EnvironmentCreateParams`, used in Java code for Claude Managed Agents (beta), become available once the SDK is installed. With Maven, installation is a single dependency entry made of a group, an artifact and a version such as 3.24.0:

```xml
<dependency>
    <groupId>com.anthropic</groupId>
    <artifactId>anthropic-java</artifactId>
    <version>3.24.0</version>
</dependency>
```

The group is `com.anthropic`, and the artifact that carries the Anthropic Java SDK is called `anthropic-java`.